Tools in a conversation sent to the Claude API's `POST /v1/messages` endpoint can cause three kinds of 400 error. Having too many tools available after a message, or tools too large in size, gives `available_tools_limit_exceeded`. Pointing a tool change or MCP tool listing at a tool or MCP server undefined at that point in the conversation gives `tool_reference_unresolved`. Making a tool available in `messages` under a name that an available tool of a different kind, or of a different MCP server, already holds gives `tool_name_conflict`.